With the holidays approaching, Marcus, who handles HR for a restaurant group, needs to see how much leave people have left and work through a pile of vacation requests. The group keeps these records in Justworks.

The Justworks Official MCP Server, which connects a Justworks account to Claude and is listed in the Claude marketplace, has five time-off tools. Two concern balances: create_time_off_balances_report and get_time_off_balances_report_by_id, whose names describe creating a balances report and fetching one by its ID. Two concern requests: list_time_off_requests and review_time_off_request_by_id. The fifth, list_time_off_policies, covers policies. The server's listing names time-off balances and requests among the data HR admins can access, and says users can run reports and ask questions in plain language. Marcus would start by connecting his Justworks account and then asking in Claude.